**The update went smoothly: `/readyz` returns 200 and `doctor` is all check marks. I like tidy disks, so can I delete the previous Claude Code and proxy version from the Agent Proxy VM now?**

Not yet. Passing `/readyz` and `doctor` isn't the point at which you clean up after updating the self-hosted Agent Proxy. Keep both the old Claude Code and the old proxy version on disk until a runner's session has worked through the updated proxy.

Rolling back an update is the one case in which the proxy should move to an older Claude Code, and it's why you recorded the old version before updating. Wait for that working session, and treat it as the condition for removing either one.